`not_available` and a limit to a group of members are both things that a plugin's installation settings can set, and neither is a dependable off switch in Slack. A Claude Tag Bundle, which loads plugins into Claude's Slack sessions, can go on loading a plugin it holds despite either setting. Stopping the plugin means removing it from where it was added, including each Bundle. Claude Enterprise organizations can edit Bundles with the Claude Tag API, which is in beta and open only to them.